ChatAndBuild, a no-code platform on which people create AI applications in natural language, reduced app development time by 90% with Claude, according to Anthropic's case study. The figure applies to users who were building AI-powered platforms. It is one of three results the case study lists as achieved by ChatAndBuild with Claude.